**Repeating an NDA review without a saved skill**

The message that first asked Claude to review a counterparty's NDA is worth keeping. It holds your instructions, such as starting with a recommendation, quoting each clause with its section number, and ending with sources and assumptions. Sending it again with a new draft is the fallback for anyone who can't save the process because skills, Claude's feature for storing workflows, are switched off for them.